**I'm new to Qlane and my repository has nothing configured yet. How does the Claude plugin get testing started, and where do my test logins go?**

The Qlane plugin for Claude handles this with its `setup-env` component, which sets up Qlane testing for a repository. According to the plugin's marketplace listing, `setup-env` finds the repository's Qlane project, or creates one if needed. It also creates a test target or fixes an existing one. For the target's variables and test credentials, the component has the developer enter them on a Qlane page, so that step is yours to do. Qlane is listed as AI QA (quality assurance) that runs an app in a browser on every pull request.